The audio injection flow of the Zoom Video SDK for Windows, as laid out in the Zoom plugin's Send Raw Audio example, has five stages. It begins with an audio source, which may be a file, text-to-speech (TTS) or generated sound. That audio takes the form of 16-bit PCM at 32000 Hz. Next comes the callback `IZoomVideoSDKVirtualAudioMic::onMicInitialize()`, followed by `IZoomVideoSDKAudioSender::send()`. At the end, participants hear the custom audio.